**Q: Steps to turn on GitHub contribution metrics for Claude Code?**

Contribution metrics (public beta) compare code shipped with and without Claude Code. They're for Team and Enterprise organizations on GitHub Cloud, and exclude Console users and organizations with zero data retention (ZDR) enabled for Claude Code. To set them up:

1. Install the Claude GitHub App (github.com/apps/claude) on your organization's GitHub account.
2. Log in with an Owner or Primary Owner account.
3. Open **Organization settings > Claude Code** (claude.ai/admin-settings/claude-code).
4. Enable the Claude Code analytics feature if it isn't on yet.
5. Toggle on **GitHub analytics**.
6. Select the GitHub organization or organizations to include in the comparison.

Allow up to 24 hours for data to appear.